**Nothing to opt into**

Developers sometimes ask whether each computer use action has to be switched on by hand. It does not: every one of the 17 member tools, `zoom` included, begins with `enabled` equal to `true`, and each has `defer_loading` (used for tool search) equal to `false`. You write settings only for the members you want to differ, and the ones you skip retain both defaults. The place for those overrides is the `configs` parameter of the `computer_toolset_20260801` entry, with the member's name as the key.